Changed API endpoints, stale code examples and drifting parameter names often went unnoticed for weeks or months, because technical writers reviewing commits by hand were outpaced by the volume of changes. At the same time, developer relations teams were swamped with repeat questions whose answers were already in the docs. Anthropic's case study names these as the two persistent problems facing customers of Mintlify, the developer documentation platform, before it brought in Claude.